Three things contribute to the `anthropic-beta` header when the Anthropic Terraform provider lists a tunnel's certificates. The first is `mcp-tunnels-2026-06-22`, which is always sent and needs no configuration. The second is whatever the provider's own `betas` setting holds. The third, for adding further values on top of those two, is an optional list of strings: the `betas` argument of the `anthropic_beta_tunnel_certificates` data source.

```hcl
data "anthropic_beta_tunnel_certificates" "certs" {
  tunnel_id = "tnl_..."
  betas     = ["..."] # sent in addition to mcp-tunnels-2026-06-22
}
```